An API security architect at a media company maintains a wiki page listing the MCP servers connected to Claude Enterprise. Teams add and remove servers without updating it. All he is after is an accurate list; what employees type to Claude is irrelevant to the job.

Salt Security's integration with the Claude Compliance API matches that narrow goal. It gives security teams a continuous, authoritative inventory of every MCP server connected to Claude Enterprise, tracking added, removed, and active servers. It works through a single read-only scope that never touches prompts or conversation content.

The Compliance API is how security platforms monitor Claude activity. To use it, the organization's Primary Owner enables it from Organization settings > API; no other role can. An access key is created on the same page, and the Salt Security setup guide explains how to connect.